# Design Review: Hand-Written Tool Schemas Versus MCP

**Proposal under review.** A Python team wants Claude to work with an external service. The plan is to write a JSON schema for every tool by hand and to execute all the tools on the team's application server.

**Comment 1: the application server carries two burdens that it could shed.** Under this plan the team's server both defines the tools and runs them. The Model Context Protocol (MCP) was designed so that tool definition and tool execution shift from your server to specialized MCP servers. Adopting it would leave the application with an MCP client that talks to such a server.

**Comment 2: the manual schemas are avoidable.** Even if the team builds the MCP server itself, nobody has to write the JSON schemas manually. The MCP Python SDK defines tools through decorators, with type hints and Field descriptions describing them in Python. Connecting Claude to services and data sources without hand-written tool schemas is what MCP is for.

**Comment 3: the transport objection does not apply.** One author worried that MCP would commit the team to a single way of moving data between components. MCP's communication system is transport-agnostic. What the client and the server share is a set of message types that they exchange, and the protocol does not depend on one specific transport.

**Requested changes.** Move the tools to an MCP server, define them with the Python SDK's decorators in place of the hand-written schemas, and add an MCP client to the application.